The VC++ redistributable, Microsoft's Visual C++ runtime package, is what a target machine lacks when a Zoom Windows Meeting SDK app works on the development machine but fails there. That diagnosis comes from the Zoom plugin's deployment guide, which offers two fixes. The developer can bundle the runtime DLLs with the app, or can require that the VC++ 2019 Redistributable be installed.